**Q: What's the name of Anthropic's official Docker image for Claude Code self-hosted runners? I can't find one to pull.**

There isn't one: Anthropic doesn't publish a pre-built runner image. For self-hosted environments, which are in public beta on Team and Enterprise plans, you build your own image around the `claude` binary.

Layer in whatever toolchain your repositories need. That can include language runtimes, compilers, package managers and MCP (Model Context Protocol) sidecars. If your repository needs a particular compiler to build, for example, install it in the image. After building, push the image to your own registry and reference it from your deployment, such as a Kubernetes or Compose setup.